"Why is my shop map all empty shapes with no numbers in them?" a second-shift lead asked after opening the daily report. The report came from `daily-production-report`, a skill in the claude-for-manufacturing plugin, and its floor view also said the layout needed confirming.

One cause set out in the plugin's floor layout contract is a missing `Confirmed by` value. That header line holds the name or role a person typed, plus the date, and it is never taken from the account. Without it, the skill treats every machine row as `proposed`. Only `confirmed` rows draw figures, so the view draws outlines only and says the layout needs confirming.

The fix is an attended setup turn, the only kind of run that writes the layout: a person confirms the matches and types a name or role, giving a line such as:

```
- **Confirmed by:** plant manager, 2026-11-10
```